A freelance bookkeeper is helping a bakery client set up recurring reports and wants to know what has to be decided in advance. In Anthropic's Small Business plugin, the report-builder skill answers with its report spec, the structure that every report resolves to before data is pulled. It has eight fields:

```
Report name:  <short, owner-recognizable>
Cadence:      one-off | weekly | monthly | quarterly
Period:       <the window each run covers>
Comparison:   <prior period | same period last year | target | none>
Grouping:     <dimension, or none>

Metrics:
  <name>  =  <formula>  [source]
  <name>  =  <formula>  [source]

Sources:      <connectors used, or "uploaded file">
Notes:        <anything the owner clarified>
```

The name should be short and recognizable to the baker. Period is the window each run covers, Grouping is a dimension or none, Sources lists the connectors used or "uploaded file", and Notes holds anything the owner clarified.